To make a deployment execute right away on the Claude API, a developer sends a POST request to the deployment's own path with `/run` appended, which gives `POST /v1/deployments/{deployment_id}/run`. That operation is named Run Deployment Now, and it belongs to the beta part of the Claude API. What comes back describes one execution of the chosen deployment.